**Where tunnel setup finds its identity token**

Out of the box, the setup component in the Anthropic Helm chart for Claude Platform MCP tunnels (research preview) presents a projected Kubernetes ServiceAccount token for Workload Identity Federation. A team whose tokens come from Vault, SPIFFE or a cloud-SDK sidecar can substitute that OIDC token in two steps: make the file available through `setup.extraVolumes` plus `setup.extraVolumeMounts`, then tell the chart its location. Setup reads the file named by the environment variable `ANTHROPIC_IDENTITY_TOKEN_FILE`, which the chart fills from the value `api.wif.tokenFile`.